**If the signaling socket opens in the Zoom plugin's RTMS bot, the connection counts as established, correct?**

Not yet. The Zoom plugin's RTMS (Real-Time Media Streams) bot example treats the `open` event only as the moment to send its handshake. The promise in `connectSignalingSocket` resolves when a message arrives with `type: 'handshake_response'` and `status: 'success'`. A response with any other status closes the socket and rejects with `Handshake failed:` followed by `msg.error`:

```javascript
if (msg.type === 'handshake_response') {
    clearTimeout(timeoutId);

    if (msg.status === 'success') {
        console.log('[SIGNALING] Handshake successful');
        resolve(ws);
    } else {
        ws.close();
        reject(new Error(`Handshake failed: ${msg.error}`));
    }
}
```

An open socket with no successful handshake response is still an attempt in progress.